# How to put an optimized description into an Agent Skill

An Agent Skill is defined by a `SKILL.md` file. At startup, an agent loads only each skill's `name` and `description`, and it reads the full file when a task matches the description. Optimization is a loop of testing and revising that description against labeled prompts. These steps begin once you have picked the iteration with the best validation pass rate, which may not be the last one you wrote.

1. **Edit the frontmatter.** Open the skill's `SKILL.md` and replace the value of the `description` field with the selected text. This comes first, and the remaining checks apply to the updated file.

2. **Count the characters.** The Agent Skills specification enforces a hard limit of 1024 characters on `description`. Confirm that the new text is under it. Descriptions tend to grow during optimization, so a version that started short may have crept upward.

3. **Try a few prompts by hand.** With the skill installed and discoverable by your agent, send several prompts as a quick sanity check that it triggers as expected. The skill triggered if the agent loaded its `SKILL.md`, and it did not trigger if the agent went ahead without consulting it. Most agent clients expose this through execution logs, tool call histories or verbose output.

4. **Run new queries for more rigor.** Write 5-10 fresh queries that mix two kinds: should-trigger prompts, where the skill ought to load, and should-not-trigger prompts, where it ought to stay unused. Run them through your trigger eval script, the script that sends each query to the agent several times and reports the fraction of runs in which the skill was invoked.